A dental lab's technicians check crown orders through Claude, and the connection runs on one server. Each config update leaves them without answers for a while, so the developer has been updating at midnight.

The lab uses an MCP tunnel in Claude Enterprise on a single Docker Compose host. That host can keep serving if a second Compose project starts from the same directory and the first project stops only afterward. All four conditions must hold:

- The tunnel is below its tunnel client limit.
- `docker-compose.yaml` has only the `setup`, `mcp-proxy` and `tunnel-client` services.
- That file has no `name`, `networks`, `ports`, `container_name` or named volume.
- The MCP servers don't use the first project's Docker network.

If one condition fails, deploy with a gap: the host takes no new requests until open calls end and the new tunnel client connects.